"Download report" in the Claude Enterprise security center produces a report for sharing with auditors. Select it in a web browser and save the result as a PDF. The report distinguishes controls that were checked automatically from those an Owner confirmed. It reflects a comparison with Anthropic's recommended configuration and isn't a security certification.